The linear approach is one of four ways to teach the AI Fluency Framework in Claude Academy's course on teaching AI Fluency. It moves step by step through the Framework's competencies, starting with Delegation, continuing through Description and Discernment, and ending with Diligence. This approach works best for beginners who need structure and sequential building of skills.